**Q: What does the write-up from `/debug` in Anthropic's Engineering plugin look like?**

The skill's output template is a markdown "Debug Report" with four parts: Reproduction, Root Cause, Fix, and Prevention. This is the template in the knowledge-work-plugins repository:

```markdown
## Debug Report: [Issue Summary]

### Reproduction
- **Expected**: [What should happen]
- **Actual**: [What happens instead]
- **Steps**: [How to reproduce]

### Root Cause
[Explanation of why the bug occurs]

### Fix
[Code changes or configuration fixes needed]

### Prevention
- [Test to add]
- [Guard to put in place]
```

Reproduction records expected behavior, actual behavior, and steps. Root Cause explains why the bug occurs. Fix covers code changes or configuration fixes, and Prevention names a test to add and a guard to put in place.